Rafael prefers Claude Desktop to the terminal. He notices that his company's pre-edit check runs when he codes against a local folder, but never when he works over SSH on a build server.

That check is a Claude Code hook, a command delivered from the Enterprise Admin Console. On Claude Desktop 19.56994.0 or later, these hooks run in Code sessions on the developer's computer. They don't run in SSH or WSL sessions, tasks, or chats, which explains what Rafael sees.

His administrator should check one more condition. On a computer that has Claude Code managed settings, the console's hooks run in Code sessions only if those settings have `"parentSettingsBehavior": "merge"` and don't set `allowManagedHooksOnly` to `true`. Both parts must hold, or even local Code sessions in Claude Desktop run without the organization's hooks.